The quote-build skill in Anthropic's Claude for Manufacturing plugin has a fixed rule for a required rate, such as labor or burden, that has not been supplied. It tells Claude to build the cost up to that point, then name exactly which rate is missing and which lines that rate blocks. A plausible rate is never substituted. While a required rate remains unset, the output may contain no job-quantity total and no unit price for the job.